**On my Mac, chats I had with Claude in Excel never show up in PowerPoint. Is that a sync bug?**

It is how the data is stored. On macOS each Office app runs in its own sandbox container, so the Claude for M365 store is split by app. Excel, Word, PowerPoint, and Outlook always keep separate chat histories.

Inside an app's container there is one folder per address, meaning the web address an add-in is served from. Each of those folders has its own LocalStorage SQLite file, plus an IndexedDB folder containing one SQLite file per database. Your Excel conversations live in Excel's container, separate from PowerPoint's.